**Studying a complete application built on Zoom Team Chat**

For full application architecture, the Team Chat samples reference in the Zoom plugin for Claude recommends an example that manages tasks. The application lets users create, read, update and delete tasks. It also assigns tasks, tracks due dates, manages status and keeps its data in persistent storage. This official Zoom sample is named task-manager-sample, and its code is at github.com/zoom/task-manager-sample.